# Worked example: one MCP authorization, start to finish

An MCP (Model Context Protocol) client connects over HTTP to a protected server at `mcp.example.com`, following MCP authorization version 2026-07-28. Its first request has no token, so the server refuses it:

```http
HTTP/1.1 401 Unauthorized
WWW-Authenticate: Bearer resource_metadata="https://mcp.example.com/.well-known/oauth-protected-resource",
                         scope="files:read"
```

The client follows the `resource_metadata` URL to the Protected Resource Metadata, parses out the authorization server or servers, and determines which to use. Metadata discovery and client registration come next.

Scope selection is simple in this case. The 401 carried `scope="files:read"`, which has first priority, so the client SHOULD request `files:read`. Had the header lacked `scope`, the client would use all the scopes in the metadata's `scopes_supported` field, or leave `scope` out if that field were undefined.

Before any browser opens, the client also generates PKCE parameters (a `code_challenge` sent first and a `code_verifier` sent later), includes the `resource` parameter, and records the issuer it expects. It opens the authorization URL with `code_challenge` and `resource`.

The user authorizes, and the authorization server redirects the browser to the client's callback with an authorization code and `iss`, which identifies the issuer. The client checks `iss` against its recorded value, per RFC 9207, before going further.

With that check passed, the client sends the token request, adding `code_verifier` and `resource`. An access token comes back, possibly with a refresh token. The client sends its MCP request with the access token, and communication continues while the token is valid.